Three MCP servers (purchasing, invoices and supplier master) serve the hypothetical invoice agent in Anthropic's December 14, 2026 article "Don't let infrastructure slow down your agent build." Connected directly, each would be its own integration, with its own approval, credential, security review and audit log. Switching the agent from historical eval data to live production data would also require changing the connections one by one, because nothing central controls what data it can reach. The missing component in that setup is an MCP gateway.